**Q: How can I limit where Claude's web fetch tool goes and how often it runs?**

The `WebFetchTool20250910` entry in the Claude Messages API, with `type: "web_fetch_20250910"` and `name: "web_fetch"`, has several optional controls. `allowed_domains` lists domains to allow fetching from, and `blocked_domains` lists domains to block. `max_uses`, with a minimum of 1, caps how many times the tool can be used in the API request. `url_sources` sets which sources contribute to the URLs the tool may fetch; omitting it means every source. Citations for fetched documents are disabled by default and are configured through `citations`.

```json
{
  "type": "web_fetch_20250910",
  "name": "web_fetch",
  "allowed_domains": ["example.com"],
  "max_uses": 3,
  "citations": { "enabled": true }
}
```